Someone on a Claude Team or Enterprise plan who notices a different layout in the admin area may wonder whether configuration or access has been altered. It hasn't. Saved links, permissions, and the settings themselves all carry over untouched. What they are seeing is the new menu for Organization settings, which those two plans are getting, and it changes the navigation around the existing pages.